**Omitted versus nil in Ruby input schemas**

Whether a field can be left out and whether it can hold `nil` are separate choices in an Anthropic Ruby SDK schema built on `Anthropic::BaseModel`. Presence comes from the declaration: a `required` field always has to be provided, while an `optional` field may be omitted. Neither kind accepts `nil` as written, so a plain optional field that is provided needs a non-nil value. Allowing `nil` takes the `nil?: true` option, which works on any field. A required field with it must still appear, and an optional field with it can be absent or nil.

```ruby
required :unit, Anthropic::EnumOf[:celsius, :fahrenheit], nil?: true
optional :max_stops, Integer, nil?: true
```